Halfway through a large refactor, a backend developer named Olu presses Ctrl+C in Claude Code and stops the helpers that were working in the background. A moment later he realizes he wanted one of them to keep going, and he looks for a way to pick it back up.

The footer tells him how. Claude Code 2.1.326 improved the footer that appears after Ctrl+C stops background agents, and it now offers this hint:

```
↓ to resume subagent
```

The hint names the down arrow as the route to resuming a stopped subagent, one of the agents that had been working for his session. It comes with a condition: the footer offers it while a stopped subagent is listed. Olu still has one in the list, so the hint is on his screen.